Left arrow and Page Up go to the previous slide in the Claude Slides editor, and Right arrow and Page Down go to the next one, on both Mac and Windows. Claude Slides is the artifact template for building presentations in Claude. These keys change slides when nothing on the slide is selected, and a screen reader announces the new slide's number and title. With an object selected, the arrow keys move the object instead, so press Escape first.